**Which model does each of my agents use?**

A compact inventory of Managed Agents (beta), one line per agent, answers that without printing every full agent definition. Anthropic's `ant` CLI needs two flags for it: a GJSON object projection in `--transform` that names the fields to keep, and JSON Lines output from `--format jsonl`.

```sh
ant beta:agents list --transform '{id,name,model}' --format jsonl
```

Set the format explicitly. At a terminal with no `--format`, list commands open the interactive `explore` view, which ignores `--transform` on lists.